Connecting a directory to a Claude for Government tenant is an optional step, and tenant administrators who choose to take it do so under **SCIM provisioning**. While no directory is connected, the Readiness page in the tenant admin portal shows one of its tenant-level checks as unfinished. The name of that check is **Set up SCIM provisioning**.